Marisol coordinates events at a conference venue, and her team already talks to Claude in a shared Slack channel. She wants to ask it there about things behind her own login, such as her calendar, and she wonders whether a colleague in the same channel could then borrow that access.

On September 24, 2026, Anthropic announced that Claude Tag, its beta product for adding Claude to a Slack channel, supports personal connectors in channels. Personal connectors are the tools a person has connected to their own Claude account. Claude can use Marisol's connectors for requests she makes in the channel, and nobody else can use them. She also controls how the output is presented, by reviewing each response before it posts or by choosing auto mode. At the announcement, the feature was rolling out on Team plans, with Enterprise to follow.